A law student who wants study help that stops short of doing the writing can find a plugin in the Claude marketplace described in those terms. Its listing promises a planned study schedule, graded IRAC (issue, rule, application, conclusion) practice, bar prep sessions tuned to the student's jurisdiction, outlines, case briefs and Socratic drilling through questions, all "without ever writing it for you." The plugin is called Law Student.